Standard is the service tier that the Claude API applies to all requests by default. A service tier determines how a request is prioritized, and at standard tier the request is ranked alongside all other requests, with availability offered on a best-effort basis. It suits piloting as well as scaling everyday use cases. It is one of three tiers, next to Batch and Priority Tier, in the service tiers feature, which Anthropic marks as legacy.